**Credentials in the Archil EDGAR demo**

The Archil EDGAR demo in anthropics/claude-quickstarts uses three credentials. The environment key claims work and also goes into each sandbox for `ant beta:worker run`. The Archil mount token goes into each sandbox for `archil mount`. The Archil API key stays on the host. An agent runs bash in its sandbox and can read the two tokens placed there, so the sandboxes protect the host but do not protect sessions from each other. The README therefore says to scope the token to a disk that holds nothing else.